Samir, a user researcher, has two calls tomorrow: a customer who just signed and a prospect who picked a rival. He needs questions for each.

The competitive-brief skill in Anthropic's product-management plugin provides win/loss interview questions. Both lists open with "What problem were you trying to solve?"

For wins, it continues:

- What alternatives did you evaluate?
- Why did you choose us over alternatives?
- What almost made you choose someone else?
- What would we need to lose for you to reconsider?

For losses:

- What did you end up choosing? Why?
- Where did our product fall short?
- What could we have done differently?
- Would you reconsider us in the future? Under what conditions?

The question about alternatives reveals the competitive set, the products and options a company competes against. Samir uses the first list with the new customer and the second with the lost prospect.